**Q: I asked Claude to run my Claude Science analysis on our cluster, and it replied that this chat can't use the machine. Do I need to reconnect the cluster?**

For that message, the fix is a different chat. When Claude says a chat can't use your connected server, lab machine, or cluster (your own compute, in Claude Science terms), open claude.ai in your browser and start a new chat there.

Running the **Add compute** command again is the fix for a different problem in Claude Science (beta): a machine that isn't in the list or that stops responding. In that case, also check that you signed in on the machine with the same Claude account and organization.